**Our Transcripts objects stopped showing up in the customer-owned storage bucket, but Anthropic sent no failure webhook. Shouldn't the daily check have caught it?**

It might not. Anthropic's daily check can pass while only the IAM roles for Transcripts and Safety Cases are failing. In that case you might miss both events from organization webhooks (beta, Claude API), `external_storage.failed` and `external_storage.recovered`, and the bucket's `status.healthy` field in the Admin API might not change either. This case needs a check of your own: watch for Transcripts and Safety Cases objects in the bucket. The check covers buckets used for Sealed Safety Data and buckets in the `draining` status, so don't rely on these events for a bucket that receives only Transcripts and Safety Cases.